Forty words of openly cold email are said to outperform 120 words of fake-warm email. The short, honest message is also said to leave the business owner's credibility intact if the prospect ever compares notes. Both points support an instruction to Claude not to manufacture a hook, such as a signal or connection, when none exists. The claim is made by the Slop Test, the reference file that the outreach-composer skill in Anthropic's Small Business plugin uses to check drafts before the owner sees them.